**`configs` in the computer use toolset**

Inside the `computer_toolset_20260801` entry, which adds Claude's computer use tool to a request, `configs` maps member names to settings. A member is one action of the toolset, such as `type` or `hold_key`. Each member takes two settings. `enabled` defaults to `true` for every one of the 17 members, `zoom` included. `defer_loading` defaults to `false` and is meant for tool search. Any member left out of `configs` stays at those defaults, so only the exceptions need to be listed.

```json
{
  "type": "computer_toolset_20260801",
  "configs": {
    "hold_key": { "enabled": false }
  }
}
```